**Questions and answers: files and hosting with the browser toolset**

The answers below concern `browser_toolset_20260801` in the Anthropic TypeScript SDK's beta helpers, where a `filePolicy` checks `file_upload` calls and `BetaNodeFilePolicy` is the implementation that the SDK ships.

*Does setting `downloadDir` tell the browser where to save files?*
No. The driver chooses the download location. The `downloadDir` option only limits the paths visible to the model, and it does so only with `exposeDownloadPaths: true`.

*Where should downloads go?*
Point the driver at a single dedicated directory. It should sit outside every upload root (a directory the model may upload from) and beyond the reach of the model's other tools.

*May `downloadDir` be a symlink?*
Give real paths. `BetaNodeFilePolicy` compares the download directory against the upload roots exactly as they are written, apart from letter case, which it ignores.

*How do I write a file policy of my own?*
Implement `BetaFilePolicy` and base the path check on `betaCheckUploadPath(path, roots)`. The function is exported beside `BetaNodeFilePolicy`:

```ts
import { BetaNodeFilePolicy, betaCheckUploadPath } from '@anthropic-ai/sdk/helpers/beta/toolsets/node';
```

*Do path uploads work with a hosted browser?*
Your upload roots cannot be mounted in a hosted browser. One option is to refuse path uploads and use `document_ids` instead. The other is to check paths where the browser runs.

*Who controls the network for a hosted browser?*
The provider owns both egress rules and isolation. If the request interception in your driver misses a request, that request can reach whatever the provider's network can.